The enterprise-devops sample plugin, shown in the advanced example of the plugin-structure skill (plugin-dev plugin, anthropics/claude-plugins-official repository), stores its manifest at `.claude-plugin/plugin.json`. Every other part of this Claude Code plugin is placed at the plugin root, next to that folder rather than inside it.

```
enterprise-devops/
├── .claude-plugin/
│   └── plugin.json
├── commands/
├── agents/
├── skills/
├── hooks/
├── .mcp.json
├── servers/
├── lib/
└── config/
```